**Claude Tag and the Claude Managed Agents API for team agents**

Claude Tag and the Claude Managed Agents API are the two most common ways to configure a multiplayer agent, meaning an agent that works with several people on a team. They are not the only options, since there are lots of ways to set such an agent up. Claude Academy names both in its getting-started checklist for human-agent teams, where configuring the agent follows picking the space and the people.